**"AWS authentication failed" after a model becomes unavailable**

Claude Code on Amazon Bedrock shows a `403` response as "AWS authentication failed", so that wording can appear when a request fails over an unavailable model. If model availability is the cause, the session needs to move to a model your account is able to use. Pressing `s` on a highlighted, usable model makes that change for this session, and the list to do it from comes up when you run `/model`.